`transcripts_expiry_days` and `review_expiry_days` together set retention in the Terraform setup for a Claude Enterprise Frontier Safeguards (EFS) Amazon S3 bucket.

| Variable | Default | Allowed whole days |
|---|---|---|
| `transcripts_expiry_days` | 28 | 1 to 28 |
| `review_expiry_days` | 2555 (about 7 years) | 1 to 9999 |

Keep the transcript default unless Anthropic supplies a different number. Review time runs from the moment a file is written or replaced. Review summaries follow the shorter of the two values. After expiring, a transcript becomes a noncurrent version that expires 3 days later.